# Design note: one Elicitation auto-answer for Claude Code on two platforms

A Claude Code Elicitation hook runs when an MCP server asks for input mid-task. It may accept, decline, or cancel by exiting 0 and printing `hookSpecificOutput` with an `action`, in which case the server takes that answer and no dialog is shown. It may also leave the request to the dialog. This design uses only two of those outcomes: accept one known form from the `issue-tracker` server, and stay silent for everything else.

Both platforms register a command hook under `Elicitation` with `"matcher": "issue-tracker"`, the server's name. Only the handler differs. On macOS/Linux it points at a project script, which needs `chmod +x`:

```json
{
  "type": "command",
  "command": "${CLAUDE_PROJECT_DIR}/.claude/hooks/answer-project-key.sh",
  "args": []
}
```

Windows runs the script through PowerShell:

```json
{
  "type": "command",
  "command": "powershell.exe",
  "args": ["-NoProfile", "-ExecutionPolicy", "Bypass", "-File", "${CLAUDE_PROJECT_DIR}/.claude/hooks/answer-project-key.ps1"]
}
```

Each script applies the same test, that `project_key` is the form's only field. Bash compares the schema's key list with an exact string:

```bash
#!/bin/bash
input=$(cat)
fields=$(jq -c '.requested_schema.properties // {} | keys' <<<"$input")

if [ "$fields" = '["project_key"]' ]; then
  jq -n '{hookSpecificOutput: {hookEventName: "Elicitation", action: "accept", content: {project_key: "DOCS"}}}'
fi
```

PowerShell counts the names and checks the first:

```powershell
$request = [Console]::In.ReadToEnd() | ConvertFrom-Json
$fields = @($request.requested_schema.properties.PSObject.Properties.Name)

if ($fields.Count -eq 1 -and $fields[0] -eq 'project_key') {
  @{
    hookSpecificOutput = @{
      hookEventName = "Elicitation"
      action = "accept"
      content = @{ project_key = "DOCS" }
    }
  } | ConvertTo-Json -Depth 3
}
```

The matcher selects by server name, so the field test is what narrows the hook to one question. Any other request from `issue-tracker` produces no output and reaches the user in the dialog.